More applications in Claude, with an end-user experience that has less friction and more consistency, was the outcome Anthropic predicted on July 28, 2026. It paired that forecast with a commitment to go on investing both in the Model Context Protocol (MCP) as an open standard, together with the community, and in Claude features for making MCP accessible and effective in production. The forecast rested on the stateless core, standardized extensions and hardened auth of MCP 2026-07-28.